Access Transparency rules change in one place for a company that offers Enterprise Frontier Safeguards (EFS, in beta) to its customers. The different rules apply only in the organization carrying the customers' traffic, whether the company uses Claude Platform, Claude Models on Google Cloud (Anthropic managed) or Claude Platform on AWS. Access Transparency is the feature that records Anthropic personnel access to the data it covers. Your Anthropic account team can tell you which of your organizations and workspaces have it.